**How do I add up tokens for a Managed Agents session from OpenTelemetry traces without counting twice?**

Sum the `gen_ai.usage.*` attributes on the session's `anthropic.model_request` spans. The Claude API emits one of these for each model call inside a turn. If you use outcomes, include the `anthropic.session.outcome_evaluation` spans too. The parent `anthropic.session.turn` spans have no usage attributes, so totaling across the trace never double counts a turn and its model calls.

These are API spans, delivered through a Console telemetry destination, and the feature is in beta. Don't bill from them: delivery is at least once, so duplicates happen, and an unsampled trace or disabled destination drops spans. For accounting, use the Usage and Cost API.